**I like keeping dependencies thin, so I planned to read Claude Managed Agents session events with my own `httpx` code. Any reason to use the SDK for this?**

The SDK route is the preferred one: use `sessions.events.stream()` and `sessions.events.list()` over hand-rolled HTTP for receiving Claude Managed Agents session events. The first gives you the real-time stream, and the second fetches the session's events.

Raw HTTP in Python has a trap. `httpx.Timeout(n)` and `requests` `timeout=(c, r)` are per-chunk read timeouts that reset on every byte, so a trickling connection can block indefinitely. If you go raw anyway, enforce a deadline with `time.monotonic()` at the loop level. The stream itself has no replay, so on each connect or reconnect, open it, list the events and dedupe by event ID.